**Code review: an async tool loop that ignores pending server calls**

This Python fragment builds the next Claude Messages API `user` message for an agent that uses async tools, where slow calls get a `tool_result` with `status: "running"` and a late result afterward. The helper functions and variables are the application's own.

```python
if claude_called_wait:
    block_until_job_finishes()
content = results_for_new_calls + late_results
content += queued_user_text
messages.append({"role": "user", "content": content})
```

The agent also uses server tools and the MCP connector, so a response can hold a `server_tool_use` or `mcp_tool_use` block that has no result yet.

**Comment 1, blocking on wait.** Leaving Claude's wait tool call unanswered until a job ends is the normal pattern. It is wrong when the response has such an unfinished block, because the API runs that call only on the next request. Skip the blocking step and answer the wait call promptly.

**Comment 2, combining results.** This line is correct when `stop_reason` is `tool_use`. All of the response's `tool_use` blocks are answered in one message, a new call's first result may be a running one, and late results from earlier calls can join them.

**Comment 3, user text.** Appending `queued_user_text` unconditionally breaks a rule. As long as a server tool call, an MCP connector call, or a run of Claude's code (programmatic tool calling) is unfinished, the message may hold nothing except `tool_result` blocks. Keep the text queued until a response leaves none of those open.

**Comment 4, missing branch.** Nothing handles `pause_turn`, where no `user` message should be appended. Testing may not reveal this, since the API accepts a late result sent with a paused response. Claude, on a model such as `claude-opus-5-6`, might then take the result for text in the other tool's output, tell the user, and wait.